`anthropic.BetaManagedAgentsSessionErrorEvent` is the Go SDK (beta) type for an error reported inside a Claude Managed Agents session stream, and its text is in `event.Error.Message`. Receiving one does not justify leaving the event loop, since work in the session can stay open. Print or log the message and go on to the next event.

```go
for stream.Next() {
    switch event := stream.Current().AsAny().(type) {
    case anthropic.BetaManagedAgentsSessionErrorEvent:
        fmt.Printf("\n[Error: %s]\n", event.Error.Message) // keep streaming
    }
}
```